The `incident-investigate` checklist in Anthropic's claude-tag-oncall plugin cautions that the test that "verified" a fix may bypass the broken part. An end-to-end check proves only the path it actually enters, so one that injects its input downstream of the failing component has never exercised that component, however green it runs. Before trusting "verified", the checklist says to ask where the check enters the pipeline, and to verify a fix through the same door the real traffic uses.